Fetching a single workspace is the operation where the SDK and the `ant` CLI differ for Claude Admin API workspaces (`/v1/organizations/workspaces`). Both can create, list, update and archive. The CLI group `ant beta:organization:workspaces` stops at those four commands. The SDK accessor, `client.beta.organization.workspaces` in Python releases from August 26, 2026 on, has five methods, and the extra one is `retrieve`.

```python
for workspace in client.beta.organization.workspaces.list():
    print(workspace)
```